A poetry-workshop app records every event it receives while streaming Claude's feedback through Amazon Bedrock, for replay during debugging. Comparing recordings from before and after a library upgrade, the developer sees that one kind of entry has vanished and suspects a dropped connection.

The missing entry is the `amazon-bedrock-invocationMetrics` frame, and its absence is expected. When streaming from Bedrock, the `anthropic` Python SDK 1.x skips event types that it does not know, where 0.x yielded them to the caller. That frame is the only known case of such an event type.

This app only recorded the frame and never read it, so no change is required. Code that filtered those frames out can be deleted. Code that consumed the invocation metrics loses them on 1.x, and the SDK asks those users to open an issue.